**Gaps in a due-diligence report**

An acquisitions tool reads a target company's contracts in bulk. Analysts complain that findings get missed, and that they can't tell which files went unread.

In Claude Managed Agents (beta), the agent writes each dynamic workflow itself, meaning the background program that runs many agents. Plain instructions can guide how a workflow run does its work: the split, the response to a failing agent, and the time allowed.

```text
In a run, use one agent per contract. Then have a second agent review every contract, not only the ones where the first agent found something, and look for what the first agent missed. Anything that fails the review gets redone and reviewed again.
One agent failing must not fail the run. If an agent fails to read a contract, list that contract as not covered. When the run ends, tell me which contracts weren't covered.
Give the run a one-hour time limit.
```

The agent needs the `multiagent_20261001` type, unavailable on Amazon Bedrock.